**Checking my notes on the Midnight Galaxy theme from the anthropics/skills repo: Silver is for text and Lavender is the accent. Do I have those the right way round?**

Yes, that matches the theme. Midnight Galaxy, defined in the theme-factory skill of Anthropic's anthropics/skills GitHub repository, assigns Lavender (`#a490c2`) the role of "Soft accent color." Silver (`#e6e6fa`) is listed for "Light highlights and text," so your notes can add highlights to its job alongside text. These two colors complete a four-color palette whose other members are Deep Purple (`#2b1e3e`), the rich dark base, and Cosmic Blue (`#4a4e8f`), the mystical mid-tone.